An employment counsel has thirty minutes with the company's tax advisers before a foreign hire and little tax background of her own. She needs an agenda that will not miss anything.

The international-expansion skill in Anthropic's employment-legal plugin supplies the questions that legal should ask tax counsel, filled in with the role type and country:

1. Does hiring this role in this country create a permanent establishment (PE) or taxable nexus before the company has an entity?
2. What is the exposure window if hiring starts before the PE question is resolved?
3. How are equity awards (RSUs/options) taxed there, and is local tax counsel needed to advise employees at grant and vesting?
4. If an entity is set up, what intercompany services agreement is needed between the subsidiary and the US parent?

The skill marks this consultation as always required before the first hire.